Client-side tool results are, by default, an allowed URL source for the Claude API's web fetch tool, and that holds even when the result merely echoes text Claude produced. A command that prints its input is one example. A tool that runs code written by Claude is another, since it returns whatever the code prints. Any URL Claude placed in that code therefore becomes fetchable, unless the `url_sources` parameter on `web_fetch` excludes the results of that tool.